**Effort: what a lower level buys on the Claude API**

Effort lets a developer give up some intelligence in return for lower latency and lower cost, with no change of Claude model. Anthropic measured the cost side on 134 repository coding tasks from October 21 to 23, 2026, on Claude Managed Agents. Claude Opus 5.5 passed 72.1% of attempts at `medium`, its default, for $4.78 USD per attempt. At `low`, Claude Opus 5.5 passed 63.0% for $1.84 USD per attempt. Those costs were token costs at list prices and excluded session runtime.